# Decision guide: are you ready to set up Claude Models on Google Cloud (Anthropic managed)?

Claude Models on Google Cloud (Anthropic managed) is one of two Google Cloud offerings for Claude models. With this one, Anthropic runs the Claude API, requests go through your Google Cloud project, and Google Cloud handles billing and access. Four questions settle whether to begin setup now or to prepare first.

**Do you have an existing discount?** If so, hold off and contact your Anthropic or Google Cloud account representative before the first setup step. A discount can't be applied to usage that has already happened.

**Do you hold the required permissions?** Setup calls for three:

- Permission to purchase in Google Cloud Marketplace on your billing account.
- Permission to enable services on the project.
- An IAM role that lets you open the Claude Console, which the last step requires. Among the three predefined roles (`roles/claude.viewer`, `roles/claude.user` and `roles/claude.admin`), only `roles/claude.admin` on the project allows it.

**Are you expecting to land in your company's current Anthropic organization?** That will not happen. Setup creates a new organization for the Google Cloud project, distinct from whatever the company already has with Anthropic. A Claude Enterprise organization stays separate too.

**Which email address will be the contact?** The Anthropic setup flow asks for one. Anthropic sends setup and service notices to it, so it should be an address whose messages get read. The address has a second use that applies only if you enable HIPAA readiness: in that case Anthropic records it together with your acceptance of the Business Associate Agreement (BAA).

When all four answers are settled, start by subscribing in Google Cloud Marketplace.